An engineering consultancy's IT manager, Fatima, is writing onboarding notes. She would like surveyors to pick their work account from the system's own Microsoft dialog instead of being sent to a web page.

In Claude Desktop on 3P with Microsoft Foundry, the broker flow of in-app Entra ID sign-in works this way. It uses the OS identity broker, the operating system's native Microsoft identity component, and is selected by setting `inferenceFoundryAuthFlow` to `broker`.

Her notes can describe the steps like this: after clicking **Sign in with Microsoft**, the user sees the operating system's native Microsoft account picker and selects or signs in to a work account. The dialog closes, the app closes its sign-in page, and nothing opens in the browser.

Each device must meet the broker's platform requirements. The app registration needs **Allow public client flows** enabled and the platform's broker redirect URI added.